When C# code calls the beta Messages endpoint of the Claude API, it needs the beta counterparts of the ordinary request and response types. A developer looking for context-editing configs, compaction configs, `BetaRequestMcpServerUrlDefinition`, `BetaMessage` or a `BetaTool*` class will find them in one place in Anthropic's official C# SDK. The beta versions of `MessageCreateParams` and `Speed` share that place, which is the `Anthropic.Models.Beta.Messages` namespace:

```csharp
using Anthropic.Models.Beta.Messages;
```